**`await thread.Send(...)` in the C# SDK**

`await thread.Send(...)` sends one turn on a message thread, the beta Messages API feature that stores a conversation server-side. The `thread` object comes from `client.Beta.Messages.Thread`, an extension method in `Anthropic.Helpers.Beta` that ships in C# `Anthropic` 13.2.0 and later. Its argument is a `ThreadCreateParams`, whose `Messages` property is required, so a conversation with no history sets it to `[]`.

```csharp
var thread = client.Beta.Messages.Thread(new ThreadCreateParams { ..., Messages = [] });
await thread.Send(...);
```